**Worked example: triaging a personalization feature**

The use-case-triage skill of the privacy-legal plugin, in Anthropic's claude-for-legal repository, uses this command as its own sample:

```
/privacy-legal:use-case-triage "New feature that uses behavioral data to personalize content recommendations"
```

The result depends on the team's configured practice profile, so the walk-through below shows what the skill's instructions have Claude check and report.

**Policy check.** Two of the listed conflicts turn on how data is used and categorized. If the privacy policy says "we use data only for [purpose]" and the activity uses the data for a new purpose without fresh consent or a legitimate interest assessment, that is a conflict. Another arises if the activity creates a new data category that the policy's user-rights process wasn't built for. A direct conflict means STOP, with no "proceed with caution" option, until the policy is updated or the activity is redesigned.

**Report.** Whatever the outcome, the output opens with a one-sentence bottom line, restates the activity as understood, and assigns PROCEED, PIA REQUIRED, DPIA MANDATORY or STOP. PIA stands for privacy impact assessment and DPIA for data protection impact assessment. Three short answers follow: whether the house trigger (the team's own PIA criteria) was met, whether a GDPR mandatory DPIA trigger applies, marked N/A when GDPR is not in the footprint, and whether a privacy policy conflict exists.

**Handoff.** Because the request describes a new product feature, the product counsel handoff fits:

> "If this is part of a product launch, loop in product counsel. Use `/product-legal:launch-review` — it will detect the privacy component and route to this plugin."

The skill's other handoff, to AI governance, is added only if it is relevant too. Appending both as boilerplate is what Claude is told to avoid.